# Decision guide: which Claude Code control changes how hard Claude thinks?

On models with adaptive reasoning, thinking is optional at each step, which lets Claude answer routine prompts faster and save deeper thinking for steps that benefit. The effort level is the primary control over how much extended thinking, the reasoning emitted before a response, those models do. The right way to change it depends on your situation.

**You are between turns and want one step more or less.** Press `Shift+Up` or `Shift+Down` in the prompt input. Accepting a **Change effort level?** question can cause a prompt cache miss, so the next response may take longer and cost more.

**Those keys scroll the window or do nothing.** Terminals such as Konsole, Git Bash and Apple Terminal don't always forward them. Try `Ctrl+X =` and `Ctrl+X -`. If the level stays put, check the shortcuts' version, model and provider requirements, or choose a level with `/effort`.

**Claude is in the middle of a turn in a terminal session.** Run `/effort`. After it confirms, your next message runs at the new level. You can wait, accepting that the current turn may finish at the old level, or queue a message such as `keep going` with `Enter`. The queued message doesn't interrupt the turn. It reaches Claude once the current tool calls finish, or when the turn ends at the latest, and the new level applies from there.

**A subagent or teammate does the work.** If it runs on the main conversation's model and has no other level set, it follows the level you pick in the session or pass with `--effort`. On a different model, that level doesn't carry over. Set `effort` in a subagent's definition to choose its level.